**One type for many tool results**

A function that accepts results from many different Claude Code tools can use a single union in the TypeScript Agent SDK. It spans file work (`FileReadOutput`, `FileEditOutput`, `FileWriteOutput`, `NotebookEditOutput`), search (`GlobOutput`, `GrepOutput`), the web (`WebFetchOutput`, `WebSearchOutput`), plan mode (`EnterPlanModeOutput`, `ExitPlanModeOutput`), worktrees (`EnterWorktreeOutput`, `ExitWorktreeOutput`), and MCP (`McpOutput`, `ListMcpResourcesOutput`, `ReadMcpResourceOutput`, `ReadMcpResourceDirOutput`). It also covers `BashOutput`, `AgentOutput`, `WorkflowOutput`, and the Cron and Task output types. This union is named `ToolOutputSchemas`.

```typescript
import type { ToolOutputSchemas } from "@anthropic-ai/claude-agent-sdk/sdk-tools";
```